**More file types coming down from remote machines**

Anton set up his lab's third-party deployment of Claude Desktop with a script that installs a configuration file on each computer. After an update, researchers working in Code could download more kinds of files from their remote servers than before, though he had changed nothing.

The setting involved is `remoteFileDownloads` (beta), which Anton had never set. For third-party deployments, v6.6395.0 (2026-11-17) changed its unset behavior: it allows all but blocked file types from SSH hosts and WSL in Code.

How the configuration arrives decides the outcome. Device policy for the app, a configuration server, Admin Console or managed Claude Code settings keep the setting `limited`. A script-installed file doesn't. To keep the stricter behavior, Anton must set `remoteFileDownloads` to `limited` in the file that his script installs.